Up to 24 hours can separate the `iat` and `exp` claims of a token that Azure issues to a managed identity. A workload cannot get around this by refreshing early: Azure caches the token per resource for that whole window and gives no way to force a new one. For Workload Identity Federation with the Claude API, the Anthropic federation issuer therefore has to accept the full span, even though a leaked Microsoft Entra token then stays exchangeable longer. The field to set is `max_jwt_lifetime_seconds`, with the value `86400`.